Two deployments of a birdwatching field-guide chatbot run side by side: one calls the first-party Claude API at `api.anthropic.com`, and the other uses Claude Platform on AWS. The developer has drafted one email asking Anthropic to stop storing prompts and replies after each response, but she can't tell where to send it.

She is asking for zero data retention (ZDR), which keeps prompts and responses from being stored at rest after the API response is returned, except where needed to comply with law or combat misuse. The request goes to a different contact on each platform. For the first-party Claude API, she contacts the Anthropic sales team at claude.com/contact-sales. For Claude Platform on AWS, she asks her Anthropic account representative to enable it. ZDR is enabled per organization, so each organization involved has to have it enabled separately.